**1000 and 200: list sizes to check before growing a Claude Tag Bundle**

Before a script appends to a Bundle, it can check two numbers. A repository list that gains an entry may have no more than 1000 entries, and a `plugin_ids` list that gains a plugin may have no more than 200 distinct IDs. Going over either number produces a `400`, and trimming the list to size clears it. The Claude Tag API (beta, Claude Enterprise only) names the first failure `repository_limit_exceeded` and the second `plugin_limit_exceeded`.